**Is the OAuth token from a vaulted client secret hidden too?**

*My Claude Managed Agents agent would run an OAuth client-credentials grant with a secret from the vault. I believe the platform masks whatever token comes back. Is that right?*

It isn't masked. Vault secret substitution is outbound only: the real value of an `environment_variable` credential replaces the sandbox's placeholder as a request leaves, but responses reach the sandbox unredacted. A client that exchanges the secret for a session token, as the client-credentials grant does, receives that token in the sandbox in the clear.

Move the exchange out of the sandbox. Perform it yourself in your own application, then store the resulting token in the vault instead of the client secret. Sandbox code then works with a placeholder for the token.